**Claude Security integrations: API, connector, webhooks**

Claude Security, a beta feature for Claude Enterprise accounts that scans code for vulnerabilities, connects to your tools in three ways. The Claude Security API pulls findings into ticketing, vulnerability management, and reporting tools and lets you resolve them from there. The Claude Security connector lets an engineer pull up, fix, and resolve a finding in one Claude or Claude Code session. Webhooks push new-finding events into your systems in real time, for example into Slack or Jira.